**I can't travel, so I was wondering whether Anthropic planned any way to watch Code with Claude remotely. I'd heard just the San Francisco one was going online.**

More than San Francisco was included. Anthropic announced that three events in its Code with Claude developer series would be livestreamed: San Francisco on May 6, London on 19 May and Tokyo on 10 June. Access to the stream required registering. Anthropic asked people to register for access and said it would send them details closer to the event. Watching remotely carried no fee, since Anthropic stated that livestream access is free, as is attending in person.